**`required: false` in `executeWithDegradation`**

An operation with `required: false` is optional in the `executeWithDegradation` example from the Zoom plugin's authorization-patterns reference. When the access token lacks scopes for such a step, the chain does not fail. The function logs a warning, records the step as skipped along with the reason and the scopes it needed, and moves on to the next operation.

```javascript
console.warn(`Skipping ${op.name}: insufficient permissions`);
results.push({
  name: op.name,
  skipped: true,
  reason: 'insufficient_permissions',
  required_scopes: op.requiredScopes
});
continue;
```